**My Claude API agent has to move to a model with preserved thinking. Does the migration tooling include anything that greps the code for me?**

Yes. Preserved thinking ties each `thinking` block's signature to the system prompt, tools and messages before it, on models such as Claude Fable 5.2 and Claude Haiku 5.5. The migration workflow's diff script has a scan mode:

```text
python3 shared/preserved-thinking-migration/prefix_diff.py --scan path/to/repo
```

It prints `file:line` leads grouped by cause: timestamps and environment reads inside prompt builders, slicing of the messages array, tool lists mutated after session start, the opening message rebuilt from state, tool results trimmed after the fact, reminder tags stripped with a regex, thinking blocks filtered out, round trips through the app's own message model, media caps and URL re-signing. These are regex matches, so confirm each one before reporting it.